**Data folders under Claude Science remote control**

Remote control gives Claude Science access to data on a connected machine through folders you name in your request. For example: "Plot the counts in /data/liver-rnaseq." By default, Claude reads data folders and leaves them unchanged. Whatever results it produces are saved in the folder you chose while setting up the connection.